**Glossary: terms in Security posture events (Compliance API)**

**Security posture event.** An activity in the Compliance API's Activity Feed that logs a change to one of the attestations an organization keeps on the Security posture page.

**SIEM.** A security information and event management system. Security posture events can be ingested into one.

**Attestation.** The value that an organization saves for a security control, with or without an end date.

**`org_security_control_attestation_updated`.** The activity type for attestation changes. One type serves five kinds of event, and the `action` field tells them apart: a person records an attestation (`attested`), changes it (`changed`), saves it again (`renewed`) or clears it (`cleared`), or the attestation ends automatically (`lapsed`).

**`control`.** A string naming the security control concerned, for example `directory_sync_enabled` or `oauth_conditional_access`. It is opaque, so code should not pick it apart, and undocumented identifiers should be passed through. Nothing in the activity reveals whether the control is automatic, manual, or information-only.

**`status`.** The value of the attestation, missing when the attestation was cleared. It takes one of three values:

| Value in the feed | Meaning |
| --- | --- |
| `completed` | Completed |
| `accepted_risk` | Accepted risk |
| `control_failed` | Attested as Failed |

**`previous_status`.** What the attestation held before this change, drawn from the same three values. An activity whose `action` is `attested` lacks it.

**Reviewed.** A value that someone can attest for an information-only control. The feed has no separate string for it and writes `status` as `completed`. Because the activity also omits the kind of control, the activity alone does not show whether `completed` stands for Completed or for Reviewed.